The `sandbox` key in a Claude Code settings file sandboxes commands when `enabled` is `true`. Inside it, `filesystem.allowWrite` lists writable paths and `network.allowedDomains` lists pre-allowed domains. This configuration makes the build directory `/tmp/build` writable and pre-allows the npm registry and example.com domains.

```json
"sandbox": {
  "enabled": true,
  "filesystem": { "allowWrite": ["/tmp/build"] },
  "network": { "allowedDomains": ["registry.npmjs.org", "*.example.com"] }
}
```